A birdwatching app's species-guide agent used to pull in recent sighting pages from the web. Since the team upgraded self-hosted Claude Managed Agents from 0.14.0, the agent still answers, yet it never looks anything up, and no error appears.

The cause is a changed default. After 0.14.0, the web tools `web_search` and `web_fetch` are off by default. Leaving them off affects agents in two ways. An agent that names either tool and leaves that tool on can't start sessions. Other agents, like this species guide, lose the tools with no error.

The fix for both cases is to turn on web tools for the deployment. Anyone upgrading from 0.14.0 or earlier whose agents use `web_search` or `web_fetch` should include that change in the upgrade.